**Q: My Claude Code mod has a timer and also reads an environment variable. Am I stuck with tests that sit around waiting, and with setting real variables in my shell?**

Neither is necessary. The `claude-code/testing` kit exports ready-made mocks for both, and each takes the `on` argument that your test function receives.

`mock.clock(on)` answers the mod's `$.clock` and returns a mock clock that your test advances, so a test of a timer doesn't wait for real time to pass. `mock.env` answers the mod's `$.env.get` from the variables you hand it:

```typescript
const clock = mock.clock(on)
mock.env(on, { CI: 'true' })
```

With those two lines in place, the mod's timing comes from the mock clock and its environment lookups come from the object containing `CI: 'true'`.